**`/recap` in Claude Code**

`/recap` manually invokes the recap feature, which Claude Code added in version 2.1.108 (April 14, 2026) to provide context when a user returns to a session. The feature was configurable in `/config`. In that version, users with telemetry disabled could force it with the `CLAUDE_CODE_ENABLE_AWAY_SUMMARY` environment variable. Version 2.1.110 (April 15, 2026) then enabled session recap for users with telemetry disabled, with an opt-out through `/config` or `CLAUDE_CODE_ENABLE_AWAY_SUMMARY=0`.